The tres-cost-basis skill, from the TRES Finance plugin for Claude Code, places a prerequisite gate ahead of any calculation. In TRES Finance, an organization must have a cost basis strategy (a costing method such as FIFO or LIFO) defined before a cost basis calculation can run. Claude is told to run the gate automatically whenever the user wants to calculate cost basis, or when the user first asks for help with cost basis.